Before her capstone defense, a civil engineering student has been copying chunks of her bridge-load report into the chat one section at a time, while her spreadsheet of measurements and the grading criteria sit unused on her desktop.

Claude.ai accepts the files themselves. For turning research into a presentation, the required uploads are the research paper, any research data files and the assignment rubric. Data files belong in the upload whenever they are separate from the paper, as her spreadsheet is. She can add everything in either of two ways: click the (+) button in the chat bar and browse through her files, or drag and drop the files into the chat box area. With the report, measurements and rubric attached, she asks Claude for key findings and structured presentation materials.